For the on-call Bundle, Claude Tag read-only mode refuses changes to its status and permits changes to its placement. A person can't turn a normal Claude Tag Bundle into the on-call Bundle, and can't turn the on-call Bundle back into a normal one. People remain free to attach, detach, and delete the on-call Bundle wherever it is attached. The rules concern manual changes in claude.ai and Slack, and they accompany the Claude Tag API, in beta for Claude Enterprise organizations only.